**`_meta` as the home of task information (SEP-1686)**

`_meta` is where SEP-1686, a Model Context Protocol (MCP) proposal created 2025-10-20, puts task information; the proposal adds no dedicated request parameters for it. The choice draws a boundary between "what to execute", which request parameters describe, and "how to track execution", which task metadata describes. According to the proposal, that boundary makes the protocol easier for implementers to reason about. SEP-1686 is retained as a historical record of the experimental tasks feature that shipped in the `2025-11-25` specification.